**Q: In what order do the setup and teardown calls go for a Zoom Video SDK console app on Windows?**

The Windows console example in the Zoom plugin for Claude starts with `CreateZoomVideoSDKObj()`, which returns an `IZoomVideoSDK*`. It then initializes the SDK, registers the delegate (the object that holds your callbacks) and joins the session. The Windows message loop runs next so that callbacks get dispatched. Once the loop exits, the example leaves the session and cleans up.

```cpp
IZoomVideoSDK* sdk = CreateZoomVideoSDKObj();
sdk->initialize(params);
sdk->addListener(new MyDelegate());
sdk->joinSession(context);

// Windows message loop runs here

sdk->leaveSession(false);
sdk->cleanup();
```

`addListener` has to come before `joinSession()`, and the loop belongs on the thread that made the join call.